A data analyst at a regional newspaper is learning to build a newsroom assistant. His server has run the functions that Claude asked for, and he is stuck on a small question: no person typed this output, so which side of the conversation does it belong to?

In tool use with Claude on Amazon Bedrock, tool results go into the conversation as a user message. That message contains all the tool result parts, each holding a tool use ID, the tool's output and a status. Claude Academy's Amazon Bedrock course does it in one line of Python with its own helper functions:

```python
add_user_message(messages, run_tools(parts))
```

Here `run_tools(parts)` runs the requested tools and builds the result parts, and `add_user_message()` adds them to `messages`. In the course's example, the list then holds three messages and ends in the user tool result, ready for Claude's final response.